**Q: How can my code tell that a Claude Messages API response is asking to run one of my tools, and what data do I get?**

Look at `stop_reason`. For a client tool, meaning one you defined in `tools` and run yourself, it is `tool_use`, and the content holds one or more `tool_use` blocks:

```json
{
  "role": "assistant",
  "content": [
    {
      "type": "tool_use",
      "id": "toolu_01A09q90qw90lq917835lq9",
      "name": "get_weather",
      "input": { "location": "San Francisco, CA" }
    }
  ]
}
```

Every block includes three fields. The `id` uniquely identifies that particular block, `name` says which tool is being used, and `input` is an object holding the input passed to the tool. Here the request is for `get_weather` in San Francisco. Keep the `id`, since your result refers to it as `tool_use_id`.